**Roles required to set up Claude SSO**

Single sign-on (SSO) setup for Claude is restricted to specific roles, and the required role depends on the type of organization. On a Claude Team plan or Enterprise plan, the person configuring SSO must be an Owner or the Primary Owner. In a Claude Console organization, that person must be an Admin. Confirming the role is one of the prerequisites to complete before starting the SSO setup.